**Q: Google Cloud shop here. I see Claude offered as "Anthropic managed" and as "Google managed". Different model names for Sonnet 5.6?**

No. Claude Models on Google Cloud uses `claude-sonnet-5-6` for Claude Sonnet 5.6 in both versions:

| Platform | Model ID |
| --- | --- |
| Claude Models on Google Cloud (Anthropic managed) | `claude-sonnet-5-6` |
| Claude Models on Google Cloud (Google managed) | `claude-sonnet-5-6` |
| Claude API | `claude-sonnet-5-6` |

The Claude API takes the identical string, so a project that calls Claude Sonnet 5.6 through Google Cloud and also directly through the Claude API can keep one model value for all three. The ID is fixed and has no date suffix or separate alias.